**Curious what the script looks like when Claude uses my tool from code. Is it making HTTP requests to something, or what?**

From the script's side it is a function call. Under programmatic tool calling on the Claude API, a tool that allows a code execution caller is exposed as an async Python function that takes one dict of arguments and returns a string, the text of your `tool_result`. A supported model such as `claude-opus-5-6` awaits it, parses the result and prints only what it needs. Asked for the top 5 customers by revenue, it can write:

```python
import json

rows = json.loads(await query_database({'sql': '<sql>'}))
top_customers = sorted(rows, key=lambda x: x['revenue'], reverse=True)[:5]
print(f'Top 5 customers: {top_customers}')
```

The full set of rows is an intermediate result and isn't loaded into Claude's context window. Claude receives the final output, the five printed customers.